Two weeks after emailing a batch of former students, a music school director has heard from only a few. He is tempted to schedule a follow-up, and then another one after that.

The review-reputation skill in Anthropic's Small Business plugin advises against it. Its rule for win-backs, the messages meant to bring lapsed customers back, is "Stop after one." The skill gives two reasons. A second and third attempt to someone who has not replied damages the brand. For email, those repeat attempts also damage deliverability for everyone else, meaning the business's mail to other people is less likely to get through.

The skill puts the effort into the single attempt instead: one message per customer that references something real, such as what they bought. Its wording is "One good message, then leave them alone." For the director, the former students who stayed silent get no further win-back email.